**Q: I sent Claude a photo and asked "How many marbles are in this image?" and the number was wrong. Isn't prompt engineering just a text thing? The picture should speak for itself.**

Prompting matters just as much with images. The prompt engineering techniques you would use for text also apply to images sent through the Claude API, and simple prompts often lead to poor results. A bare question like yours might well return an incorrect count. Treat the text that accompanies the image as a real prompt: give detailed guidelines, lay out analysis steps, include an example, or split the task into smaller parts. For reliable results, put time into a detailed, structured prompt instead of relying on a one-line question.